An e-commerce search team wants Anthropic's permissions gone from a Google Cloud bucket while the bucket and its key stay put. Every workspace is off it, pipelines no longer apply the setup file, and the Anthropic account team has confirmed that Anthropic stopped using it.

For Enterprise Frontier Safeguards (EFS, in beta on Claude Platform) customer-owned storage, the removal is a `terraform destroy` aimed at five grant resources, using the last apply's values:

```bash
terraform destroy \
  -target=google_storage_bucket_iam_member.object \
  -target=google_storage_bucket_iam_member.list \
  -target=google_storage_bucket_iam_member.bucket \
  -target=google_storage_bucket_iam_member.review_object \
  -target=google_storage_bucket_iam_member.review_bucket \
  -var "project_id=acme-claude-storage" \
  -var "project_number=123456789012" \
  -var "organization_id=8a3f2c1e-5b7d-4e9a-a1c6-2f4e8d0b7c35" \
  -var "bucket_name=acme-claude-retention" \
  -var "region=us-east5"
```

Replace the five `-var` values with your own, and keep the setup file with its state. Read the plan before approving it: it must add nothing, change nothing, and destroy only `google_storage_bucket_iam_member` resources.